**Worked example: reading a Sentry autofix log after a restart**

A developer runs the Sentry autofix quickstart from anthropics/claude-quickstarts, whose host starts one Claude Managed Agents session per new Sentry issue. The host restarted overnight, and the log holds several messages.

*"(picked back up)".* A session was left without a driver by the restart; a lost stream has the same effect. The host's `drive()` function replayed the session's event log and carried on. This is the normal recovery path.

*"fixes are already running".* `AUTOFIX_MAX_ACTIVE` sessions were in flight, so issue SHOP-1A was skipped, and Sentry does not redeliver. The developer can raise the limit, or run it manually once there is room:

```bash
npm run fix -- SHOP-1A
```

*A run ended `failed` with `stopped: budget_reached`.* That session spent up to `AUTOFIX_MAX_USD`. Raising the paused session's budget in the Console resumes it, while raising the variable applies to new sessions.

*`mcp_authentication_failed_error`.* Fixes had been working, so the OAuth refresh failed because the grant was revoked or the Sentry session behind it lapsed:

```bash
ant beta:vaults:credentials mcp-oauth-validate   # shows the failing step
npm run sentry-login                             # fixes it
```

*"has ended".* That issue's session is terminated. Archiving it in the Console, or with `ant beta:sessions archive --session-id ... < /dev/null`, lets the issue run again.

*A pull request closed with a host comment.* The end-of-session recheck failed closed, and the comment gives the reason. If GitHub could not be read three times in a row, the developer checks the commits and reopens it. If later commits failed inspection, which requires a failed revocation logged as "could not revoke push access", the developer reads those commits and the Sentry event.